A sales director whose company keeps information in five different tools worries that asking one question will mean waiting for five searches in a row. The search-strategy skill in the enterprise-search plugin, from the anthropics/knowledge-work-plugins repository on GitHub, addresses this with a firm instruction to Claude: "Always execute searches across sources in parallel, never sequentially."

Parallel means the queries to chat, email, cloud storage, the wiki and the project tracker run at the same time instead of one after another. The skill states the target: total search time should be roughly equal to the slowest single source, not the sum of all sources. If the director's project tracker is the slowest of his tools, the whole search should take about as long as that tracker does, without the other four adding their times on top.